An auditable comparison requires raw inputs. Step 5 of the estate-and-tax-brief skill, part of the Claude for Financial Advisors plugin from Anthropic, works from two raw normalized lists, and any matching or flagging done while the data was being collected would get ahead of that comparison with a reading nobody could audit. For that reason the readers that collect the data are barred from interpreting, matching or flagging, and each one returns only a filled schema block. Those readers are the `claude-for-financial-advisors:source-extract` subagents.